**Q: Some of my scanned paperwork is hard to read. My understanding is that Anthropic's Small Business plugin flags a number it can't make out instead of guessing. Is that so?**

A: Yes, that matches what the plugin's README states. Under the heading "No invented numbers," it says a figure that can't be read is reported as unreadable and never guessed. A second data safeguard appears as "Your data stays yours": skills read what they need for the run and write only what you approve. The README still advises you to review all outputs before use.